A semiconductor firm builds an in-house design-review bot on Claude Platform. Its organization already has Legacy zero data retention (Legacy ZDR), and the team now wants to try a model that requires data retention. The developer has drafted three separate requests: one for safeguards, one for data controls and one for an exception.

One application is enough. On Claude Platform, applying for Enterprise Frontier Safeguards (EFS, in beta) in Anthropic's Verification Portal also covers Enterprise Data Controls. Because this organization already has Legacy ZDR, the application covers a data retention exemption for Covered Models too. Covered Models are the models that require data retention, and the exemption lets the organization use supported ones under Legacy ZDR.

The exemption applies only where Legacy ZDR is already in place. It doesn't turn Legacy ZDR on for an organization that lacks it.